Which call retires a Managed Agents object in the Anthropic Rust SDK depends on the kind of object. A session resource can be deleted but not archived, through `client.beta().sessions().resources()`. A deployment or a session thread can be archived but not deleted, through `client.beta().deployments()` or `client.beta().sessions().threads()`. For a vault, a vault credential or a memory store, either action is available, because those three beta accessors carry both `archive` and `delete`.

```rust
// ThreadArchiveParams; threads have no delete
client.beta().sessions().threads().archive(thread_params).await
// MemoryStoreDeleteParams; memory stores also have archive
client.beta().memory_stores().delete(store_params).await
```